Claude Data dashboards are made for quick, exploratory questions about a company's data, such as how this week's signups compare with last month's. Claude writes the queries, runs them against the connected data source, and builds the charts. When a question needs deeper analysis, the user should send the dashboard to another tool and continue the work there.